**Q: I've been assuming that my users must type the exact skill name, like "use cookbook-audit", or a Claude Managed Agents session won't use the skill from our repo. True?**

That assumption is wrong. The model routes on intent: it compares the request with each skill's `description`, the frontmatter field in `SKILL.md` that says what the skill does and when to use it. With `anthropics/claude-cookbooks` mounted and an agent on `claude-sonnet-5-5`, a request to do a notebook audit against the cookbook style guide and give a score triggers `cookbook-audit`, though it contains neither "skill" nor "cookbook-audit". Write each description like a trigger so that this matching works. The behavior applies to skills under the repository's root `.claude/skills/`, on Anthropic-hosted (`anthropic_cloud`) environments, with the `managed-agents-2026-04-01` beta.